Zendesk's custom agent builder lets Zendesk customers create their own Claude-powered AI agents for service work specific to their business. Anthropic's Zendesk case study reports that a five-person team built it, working with Claude Code and the Claude Agent SDK. The project moved from proof of concept to early access in four months.